**From your dedicated CA to the tunnel's page in claude.ai**

After setting up a certificate authority (CA) that is dedicated to your Claude Enterprise MCP tunnel and satisfies the CA certificate requirements, you hold a certificate and a key. The key stays secret. The certificate, `ca.crt`, goes to someone with the Owner or Primary Owner role. That person visits **Organization settings > Tunnels** in claude.ai (https://claude.ai/admin-settings/tunnels), opens the tunnel's page and adds the file there with **Add certificate**.